Files deleted against the user's intent are the example Anthropic used, in October 2025, to show what can go wrong when an AI coding agent has wide access to a project. Anthropic said the risk is especially relevant in the case of prompt injection. It arises from the same abilities that let Claude write, test and debug code, namely moving through a codebase, changing several files and executing commands, all of which Claude does in Claude Code.